**For a Claude Enterprise MCP tunnel, what does Anthropic handle on the security side?**

Under the shared responsibility model, Anthropic takes on three tasks:

- It restricts tunnel access so that only Anthropic can send requests.
- It validates your server certificate against your certificate authority (CA) before sending requests to your proxy, the component in your network that decrypts requests and forwards them to MCP servers.
- It sends Claude's requests only to tunnels that your organization owns.

The access restriction has a limit worth knowing: a system between Anthropic and your proxy can still inject its own requests. Each MCP server therefore has to authenticate its callers, and requiring OAuth there falls to your organization.